`scv.tl.rank_velocity_genes` is the scVelo function (scVelo is imported as `scv`) that the veloVI RNA velocity reference uses to find the genes driving velocity. The reference belongs to the scvi-tools skill of Anthropic's bio-research plugin, in the anthropics/knowledge-work-plugins repository. The call reads the velocities stored under `veloVI_velocity` and groups cells by `cell_type`. Afterward, `scv.get_df` pulls the top genes for each cluster into a table.

```python
scv.tl.rank_velocity_genes(
    adata,
    vkey="veloVI_velocity",
    groupby="cell_type"
)

df = scv.get_df(adata, "rank_velocity_genes/names")
print(df.head(10))
```